**Q: I'm pretty new to managing Claude Managed Agents through Terraform. I'd like some of my agent's tool calls to go through on their own and others to wait for a confirmation. Where would I set that for a single tool?**

Set `permission_policy` on that tool's entry. In the Anthropic Terraform provider, the `anthropic_beta_agent` resource lists per-tool overrides in `tools.agent_toolset_20260401.configs`. Entries such as `glob`, `grep`, `read` and `web_fetch` each accept an optional `permission_policy` attribute, which controls whether calls to that tool are auto-approved or require confirmation. Since the policy sits on the individual entry, two tools in one toolset can be treated differently.

```terraform
tools = [{
  agent_toolset_20260401 = {
    configs = [
      { grep = { permission_policy = { always_allow = {} } } },
      { web_fetch = { permission_policy = { always_ask = {} } } },
    ]
  }
}]
```